**Q: I have to make my first LaunchDarkly config and I don't even know whether I want agent mode or completion mode. Will Claude walk me through it?**

The configs-create skill in the LaunchDarkly plugin for Claude covers that decision. It creates and configures configs in LaunchDarkly, and helping you choose between agent mode and completion mode is the first thing its description lists. From there it helps you create the config, add variations with models and prompts, and verify the setup. To call it by name rather than through a plain request, use `/launchdarkly:configs-create`.